The AI-powered artifacts setting, found in Settings > Capabilities in Claude, lets you turn off the ability of legacy artifacts to call Claude directly. In the updated Settings layout it's called "Artifacts that use Claude." Legacy artifacts are those made in a chat before September 16, 2026. New artifacts work another way: they ask you for permission the first time they want to use Claude.